Gintaras Rao is writing a small command-line helper that lets his teammates type a model name and see what Claude knows about it. Some teammates type the full identifier, such as `claude-opus-5-5`, while others type an alias, an alternative name for a model. His first draft has two code paths and a guess about which kind of name was entered.

Both paths can collapse into one. On the Claude API's beta Get a Model endpoint, `GET /v1/models/{model_id}`, the path parameter `model_id` is a string, and it takes either a model identifier or a model alias. Whatever the teammate typed goes straight into the URL:

```bash
curl https://api.anthropic.com/v1/models/$MODEL_ID \
    -H 'anthropic-version: 2026-10-21' \
    -H "Authorization: Bearer $ANTHROPIC_API_KEY"
```

Gintaras can delete the branch that tried to tell the two kinds of name apart.